**Finding unapproved Microsoft permissions and the tools they block**

To learn which Microsoft permissions still lack approval, and which connector tools cannot function as a result, an admin can run a check that involves signing in to Microsoft from Claude Desktop's configuration window. It requires Claude Desktop 20.3155.0 or later. On a device that receives the entry through device management or the Enterprise Admin Console, it requires 20.10192.0 or later. The check is named **Test permissions** and belongs to the local Microsoft 365 connector in Claude Desktop on 3P.